**New to Anthropic's Java SDK v3. An older example sets a type on a Managed Agents text block builder, but that enum isn't there. What should I write?**

Leave the `.type(...)` call out. In Java SDK v3, which uses Claude API version 2026-10-21, a required field with a single possible value is a `JsonValue` that the builder supplies for you.

```java
// Before
BetaManagedAgentsTextBlock block = BetaManagedAgentsTextBlock.builder()
    .type(BetaManagedAgentsTextBlock.Type.TEXT)
    .text("Hello Claude!")
    .build();

// After
BetaManagedAgentsTextBlock block = BetaManagedAgentsTextBlock.builder()
    .text("Hello Claude!")
    .build();
```

Almost every affected field is the `type` of a class under `com.anthropic.models.beta`, in `agents`, `deploymentruns`, `deployments`, `dreams`, `environments`, `memorystores`, `sessions`, `userprofiles`, or `vaults`. Optional fields still have their enum.